A reference librarian gets her blood test back and sees a marker she has never heard of. Her professional habit is to ask where an explanation comes from before she relies on it, and she applies the same test to anything she is told about her own numbers.

The Levels connector brings glucose, meal and lab data from the Levels service into Claude, and its listing in the Claude marketplace addresses her question under the heading "Grounded answers." According to that listing, "explanations of your data draw on Levels' own blog and biomarker guides." A biomarker is a measured value such as the one on her lab report. The claim is Levels' own, and it tells her that the material behind the explanations is the company's own writing. She can ask about the result in plain language with that origin in mind.